**I heard Anthropic measured about a 37% token saving from programmatic tool calling. Is that right, and on what kind of work?**

Yes, that matches the published figure. In its April 22, 2026 post "Building agents that reach production systems with MCP," Anthropic reported that in its own testing, programmatic tool calling cut token usage by roughly 37% on complex multi-step workflows. Two qualifiers matter: the number is approximate, and it was stated for complex multi-step work specifically. The saving comes from how the pattern works. Tool results are processed in a code-execution sandbox, where the agent can loop, filter and aggregate across calls, so only the final output reaches the model's context rather than every raw result.